**Length and inputs of the Claude for Legal cold-start interview**

The cold-start interview, the setup step in each Claude for Legal plugin, takes 10–20 minutes per plugin. During it, the user is asked to point at seed documents: a signed MSA (master services agreement), a playbook, a prior review memo, or whatever fits the plugin being set up. The README says more seed material is better. For someone who wants to be productive in 2 minutes, a **quick start** option is available, with refinement left for later.